**`resource_count` and `share_count` don't match**

*On an `org_user_shares_retained` activity from the Claude Compliance API, `share_count` is bigger than `resource_count`. Why two numbers?*

They count different things. This activity in `GET /v1/compliance/activities` marks a member leaving or being removed while their shares were kept. `resource_count` is the number of distinct resources the member had shared that are still shared. `share_count` is the number of shares kept across those resources, with one share per audience, so a project shared with two audiences adds one to `resource_count` and two to `share_count`.

Counting for both stops at the same fixed limit. When the `truncated` boolean is true, read each number as a lower bound and not as an exact total.